Tomas trains store managers for a mass-market clothing chain, and they keep asking what leadership means when it talks about putting AI at the center of the business. He wants concrete behaviors to describe.

Anthropic's Enterprise AI Transformation Guide for Retail characterizes AI-first retailers in five ways. According to the guide, they deliver hyper-personalized shopping that feels like having a personal stylist, even in mass-market contexts. They can identify trends before competitors, which improves the odds of getting the right products to the right stores weeks earlier. They avoid the "out of stock" frustrations that drive customers to competitors. Their service is more consistent and high-quality across every channel and touchpoint. They also make data-driven decisions in real time rather than relying on last week's reports.

Tomas can present these five points as Anthropic's vision of AI-first retail.